"Showing value to users faster" was the #1 business challenge that Bubble solved, according to its AI Engineering Lead, Zachary Tessler. The difficulty predated AI. Learning a visual development language took significant time, and newcomers to the no-code platform often quit before things clicked for them. Anthropic's Claude case study on Bubble describes this as the gap between first prompt and first app.